**Location of files included by `REVIEW.md`**

The repository root is where Claude Code's Code Review looks for files that the root `REVIEW.md` includes with an `@` line. Save them beside `REVIEW.md`:

```text
your-repo/
├── REVIEW.md
├── review-security.md
└── review-api.md
```

A path that points into a subdirectory, such as `@docs/review-rules.md`, isn't included. The exception is a skill file, written in the form `@.claude/skills/<folder>/SKILL.md`. Includes of either kind are expanded only when `REVIEW.md` is read from a protected branch.